**I enabled prompt caching on the Claude API, but my agent's requests are just as large as before. Did it fail?**

Request size is the wrong signal. Prompt caching does not shrink what your agent sends: each turn still includes the system prompt, tool definitions and all prior turns. What changes is the price. Any part that is already cached gets billed at the cache-read rate of the model you are using, a small fraction of the base input price. That rate differs by model, so check Anthropic's Pricing page for yours. Look for the effect in your input spend. If spend has not dropped, audit for cache-breakers such as dynamic content above a cache breakpoint or switching models mid-conversation.